When NAA sign-in inside the Claude Office add-in fails for every user in a tenant whose manifest has `entra_sso=1`, one cause documented by the claude-for-msft-365-install plugin is that tenant approval is still outstanding. The failure lasts until a Global Admin opens the consent URL and clicks Accept. That step is performed once for the whole tenant, and it is called Azure admin consent for Entra SSO. The URL comes from `/claude-for-msft-365-install:consent`.